**What's a good test case for my summary swap function?**

*First time unit-testing this. I use background compaction with the Claude API and want a small fixture with a known right answer.*

Use eight numbered messages. Background compaction (beta, header `compact-2026-09-04`) lets the conversation continue while a summary is written, so model three moments:

- **Request sent:** the compaction request carries messages 1 to 5, and you record a count of 5.
- **While it runs:** messages 6, 7 and 8 are appended, so the full history holds 1 to 8.
- **After the swap:** the history is the compaction block (the returned summary), followed by messages 6, 7 and 8.

The expected result has four entries. Add a second case where `stop_reason` isn't `"compaction"`; there, all eight messages must remain.